**Q: New to this. In the enterprise-search plugin, is it handled differently when one tool finds nothing versus when everything comes back empty?**

Yes, the plugin's search-strategy skill (anthropics/knowledge-work-plugins) treats these as separate fallback cases. When a single source, meaning one connected tool such as chat or the wiki, returns no results, the skill tells Claude to rework the search itself in three ways: try broader query terms, remove date filters and try alternate keywords. When all sources return nothing, the instruction changes, and Claude is told to suggest query modifications to the user. So an empty result from one tool leads to looser searches, while an empty result everywhere leads to suggestions for how the user could change the query.